State that builds up from run to run needs storage the agent can change, while fixed reference material should stay untouched by it. Claude Managed Agents covers the first case with `read_write` access, which is the default, and the second with `read_only`, meant only for that purpose. One session can have at most 8 such stores, each holding up to 10,000 memories of no more than 100kB apiece. These are the access modes and caps of a memory store.